**Q: I've deployed Anthropic's Claude Tag custom gateway sample from anthropics/claude-tag-wif-gateway-sample. Where do I click to hook it up to Claude Tag?**

You connect it from Claude Tag admin settings at `claude.ai/admin-settings/claude-tag`. Open **Federated cloud access**, find the **Gateways** section, and click **Connect a gateway**. In that dialog, enter the gateway's address in **Gateway address**, select the checkbox **This gateway checks that each token's subject belongs to your organization**, and click **Run check and connect**. Select the checkbox only if your gateway rejects every token subject outside your organization. Federated cloud access is in public beta, and gateways are connected by an organization Owner or an admin with full Claude Tag management permission.